Someone building a warehouse stock assistant in Java writes a function that adds two pallet counts, then wonders how to give the total back to Claude, since the result is a `double`. In the Anthropic Java SDK's tool runner (beta), the helper that executes tools and returns their output to Claude, a tool's lambda returns a `BetaToolResultBlockParam.Content`.

Text is wrapped with `BetaToolResultBlockParam.Content.ofString(...)`. A number has to become a string before wrapping, and `String.valueOf` handles that step:

```java
static class CalculateSum {
    public double a;
    public double b;
}

BetaRunnableTool calculateSum = BetaRunnableTool.of(
    CalculateSum.class,
    input -> BetaToolResultBlockParam.Content.ofString(
        String.valueOf(input.a + input.b)));
```

The same rule covers other structured data such as a JSON object: encode it as a string first. A returned string becomes a single text content block. The result type is imported from `com.anthropic.models.beta.messages.BetaToolResultBlockParam`.